**Q: Our shop is mostly Java, and today we run the `ant` CLI worker for our Managed Agents self-hosted sandbox. What are our prebuilt options once we add a tool of our own?**

The CLI worker won't carry you there. In Claude Managed Agents (beta), a custom tool is one that your code executes, and the `ant` CLI worker has no way to register a custom tool implementation. Serving custom tools from a prebuilt worker takes the SDK worker, `EnvironmentWorker`.

That class exists only in the Python, TypeScript and Go SDKs, so the Java SDK doesn't give you one. To stay with a prebuilt worker, write the worker process in one of those three languages and pass your tool through its `tools` factory (`ToolsFunc` in Go). In Python, `EnvironmentWorker` is imported from `anthropic.lib.environments`.